# Memo to a product owner: what the Claude Sonnet 5.5 upgrade asks of engineering

You asked whether switching our Claude API features from Claude Sonnet 5 to Claude Sonnet 5.5 means rewriting everything. It doesn't. Our existing Claude Sonnet 5 prompts should perform well as they stand, and the prompting patterns we learned on that model remain a reasonable place to begin. The work is in two request settings.

**Effort.** This setting is the main control over how much the model thinks, so it drives answer quality, latency and cost. Claude Sonnet 5.5 has recalibrated levels: a given level doesn't produce the amount of thinking it did on Claude Sonnet 5, and turns may run longer or shorter than we are used to. We need time for a new sweep across levels on our own evals. Our starting points are:

| Feature | Start at |
|---|---|
| Help chat (latency-sensitive) | `medium` or `low`, since higher effort delays the start of the reply |
| Coding agent, well-specified tickets | `medium` |
| Coding agent, harder or longer tickets | `high` |
| Everything that is neither agentic nor latency-sensitive | `high`, the Claude API default |

We raise any of these if quality calls for it.

**Output limit.** `max_tokens` has to hold the model's thinking as well as its reply, because thinking counts against it even when the thinking content isn't returned to us. A limit sized for a no-thinking request can cut an answer short. The coding agent will use 128,000, the maximum on Claude Sonnet 5.5, with a streamed response.

One scoping point for the roadmap: for the hardest long-horizon work, an Opus model is a better choice than Claude Sonnet 5.5.